A custom SPIFFE ID template in Idira Secure Workload Access (SWA) is a special case when setting up Workload Identity Federation for the Claude API. Create the federation rule with the SPIFFE ID that you expect the template to produce. Then confirm it by checking the claims of a JWT-SVID, the short-lived token SWA issues to the workload. Its `sub` claim should be the SPIFFE ID that the rule matches.